# Choosing a Compliance API activity type for a workspace settings question

The Claude Compliance API endpoint `GET /v1/compliance/activities` accepts an `activity_types[]` filter. The right value depends on which workspace setting the question concerns.

| Question | Activity type | Fields to read |
|---|---|---|
| Was a rate limit set or changed? | `platform_workspace_rate_limit_updated` | `limiter_type`, `model_group`, `value`, `workspace_id` |
| Was a rate limit taken away? | `platform_workspace_rate_limit_deleted` | `limiter_type`, `model_group`, `workspace_id` |
| Was External Storage attached? | `platform_workspace_external_storage_attached` | `external_storage_id`, `workspace_id` |
| Was the zero data retention override turned on? | `platform_workspace_inference_data_retention_enabled` | `workspace_id`, `previous_value` |
| Was that override turned off? | `platform_workspace_inference_data_retention_disabled` | `workspace_id`, `previous_value` |
| Was the workspace itself updated? | `platform_workspace_updated` | `workspace_id` |

**Rate limits.** One type covers both a newly created workspace rate limit and an update to an existing one. Its numeric `value` is the new limit, and `model_group` is the model group the limit applies to. The deletion type names the kind of rate limiter in `limiter_type` and the model group the limit applied to, and it has no `value` field.

**External Storage.** The `external_storage_id` field holds the tagged ID of the storage that was attached. After the attach takes effect, the prompts and completions that Anthropic retains from the workspace go to that storage's bucket.

**Data retention override.** On both types `previous_value` is an optional boolean that may be null. On the disabled activity it reports the override's state immediately before the change.

**General updates.** Use `platform_workspace_updated` (the `PlatformWorkspaceUpdated` object) for the activity that says a workspace was updated.